"It's not a separate initiative; it's how we work." The remark describes why AI was embedded into every role at Quantium, the analytics and AI consultancy, after the company saw that generative AI would reshape how businesses operate. By the same speaker's account, Quantium already had more than two decades of experience using AI to draw value from data. The words appear in Anthropic's case study on Quantium and Claude, and they come from Co-founder and CEO Adam Driussi.